# Questions and Answers: Law Enforcement Requests for Anthropic Account Records

**On what basis does Anthropic disclose account records?**
Anthropic PBC, the company that develops Claude, discloses account records solely in accordance with two things: applicable law and its own Terms of Service.

**Does Anthropic have a policy for government requests?**
Yes. Anthropic has policies that cover how it handles governmental requests for user information. Those policies are the place to look for more information on how such requests are treated.

**Must a request say which body it comes from?**
Anthropic asks for this. A law enforcement agent who is authorized to gather evidence for an official investigation, and who emails Anthropic for records, should state the name of the court, department, authority or agency making the request.

**How much should the request say about the legal matter?**
It should cover two points. The agent describes the legal inquiry and also states what type of matter the inquiry concerns. Anthropic lists the description and the matter type as individual items, so a complete request addresses each of them.

**Is an NCMEC report identifier expected in every request?**
No. Anthropic asks for the NCMEC report identifier when one is applicable to the matter. An agent whose matter has such an identifier should put it in the request, and the item does not apply to an agent whose matter has none.